**Q: In the Zoom Video SDK for Linux, `VideoSourceCapability` has a field called `frame`. I'm assuming that's the frame rate? And what do the status structs look like?**

A: You assumed correctly: `frame` is the FPS, and it sits next to `width` and `height`, all unsigned ints. As for status, `ZoomVideoSDKVideoStatus` has the bools `isOn` and `hasSource`, and `ZoomVideoSDKAudioStatus` has the bools `isMuted` and `isAudioConnected` plus `audioType`, of type `ZoomVideoSDKAudioType`.

```cpp
struct ZoomVideoSDKVideoStatus {
    bool isOn;
    bool hasSource;
};

struct ZoomVideoSDKAudioStatus {
    bool isMuted;
    bool isAudioConnected;
    ZoomVideoSDKAudioType audioType;
};

struct VideoSourceCapability {
    unsigned int width;
    unsigned int height;
    unsigned int frame;  // FPS
};
```